# One Jira Cloud issue through a working day

This illustrative timeline follows a duplicate bug through the Jira Cloud REST API, using endpoints from the jira-api skill's reference in Anthropic's claude-tag-plugins repository.

**Morning: a log file arrives.** A colleague named the file, so its name is kept out of the curl arguments. The reference warns that curl treats `,`, `;` and `"` in a name as more files and options, and it rules out both `file=@NAME` and reusing the original name in `filename=`. The path goes into `$f` by way of `find DIR -type f`, which skips symlinks. The file's type is unclear, so `application/octet-stream` is used:

```
curl -F "file=@-;filename=log.bin;type=application/octet-stream" -H "X-Atlassian-Token: no-check" URL < "$f"
```

Here `URL` is the issue's `/rest/api/3/issue/{keyOrId}/attachments` path, which takes a `multipart/form-data` `POST` with the field `file`. The `X-Atlassian-Token: no-check` header is mandatory and turns off the XSRF check.

**Midday: an outside page is relevant.** External web links are remote links. `POST /rest/api/3/issue/{keyOrId}/remotelink` adds one with `{"object":{"url","title","summary","icon":{"url16x16"}}}`, and `GET/PUT/DELETE` on `.../remotelink/{id}` handles it later.

**Afternoon: an older issue describes the same bug.** `GET /rest/api/3/issueLinkType` lists `Blocks`, `Cloners`, `Duplicate`, `Relates` and any custom types. `POST /rest/api/3/issueLink` creates the link from a `type` with a `name`, an `inwardIssue` and an `outwardIssue` with a `key` each, and a `comment`. `GET/DELETE /rest/api/3/issueLink/{id}` reads or removes it.

**Evening: the issue is closed.** `GET /rest/api/3/issue/{keyOrId}/transitions` shows what is valid from the current status, and `expand=transitions.fields` reveals required fields. A `POST` to that path containing `"transition":{"id":"31"}` and `"fields":{"resolution":{"name":"Done"}}` returns `204` on success.